**Could my integration test update a project tag and then assert on the cost report right away?**

That test would be unreliable. After you change a claude.ai project's tags in Claude Enterprise, the change can take some hours to reach usage and cost reports. To check that the change went through, read the project's tags from the beta Admin API instead. In Python:

```python
import anthropic

client = anthropic.Anthropic()

project_tags = client.beta.organization.apps.projects.tags.retrieve(
    "claude_proj_01KGp4eZNug9ri4kE35RSppq"
)
print(project_tags.tags)
```

Any job that depends on the reports themselves should allow for that delay of some hours.